A new account executive at a software reseller has inherited forty customers and wants to know which parts of his daily routine an assistant could help with: looking people up, fixing outdated records, checking how deals are moving, and remembering follow-ups.

The Pipedrive connector for Claude covers each of these, according to the key features in its marketplace listing. It finds deals, contacts, organisations, activities and customer information in the Pipedrive CRM. It creates and updates CRM records from natural-language requests and keeps deals, contacts and organisations up to date. It reviews pipeline progress, meaning how deals are advancing through sales stages, along with recent activities and customer interactions. It also adds notes and schedules follow-up activities. The executive can therefore look up an inherited account, correct its record and book his next call through Claude.